`client.messages.create` in the Anthropic Python SDK runs adaptive thinking through two arguments. `thinking` selects the adaptive mode and here asks for summarized thinking text. `output_config` sets `effort`, whose values are `low`, `medium`, `high`, `xhigh` and `max`. This example targets Claude Opus 5.6 at `high` effort.

```python
response = client.messages.create(
    model="claude-opus-5-6",
    max_tokens=16000,
    thinking={"type": "adaptive", "display": "summarized"},
    output_config={"effort": "high"},
    messages=[{"role": "user", "content": "What is 27 * 453?"}]
)
```